**The two Zoom OAuth endpoints**

`https://zoom.us/oauth/authorize` and `https://zoom.us/oauth/token` are the two Zoom OAuth endpoints named on the OAuth troubleshooting page of the Zoom plugin, a partner-built Claude plugin in Anthropic's knowledge-work-plugins GitHub repository. The page assigns each one its own job:

```
https://zoom.us/oauth/authorize   user consent
https://zoom.us/oauth/token       token exchange
```

The `authorize` URL is the one to use when asking the user for consent, while the `token` URL handles the exchange step. Both are on the `zoom.us` host and differ only in the last path segment.